**Why a connector's skill may not load in Claude Code**

A stray `.DS_Store` or similar system file is enough to keep a scanned skill from loading in Claude Code, and so is a `.zip` archive. Shipping minified or compiled code, or an archive the scanner is unable to open, can make the skill fail the check. A provider serving skills through a Model Context Protocol (MCP) connector should remove such files before publishing. These are the unsupported-file rules for MCP skills that go through Anthropic's security scan.